**Q: We're about to add web search to our Claude API integration, and my parser only expects plain text. What will the response actually contain?**

Expect several kinds of blocks when Claude uses the built-in web search tool (type `web_search_20250305`):

- Text blocks hold Claude's explanation of what it's doing.
- `ServerToolUseBlock` shows the exact search query Claude used.
- `WebSearchToolResultBlock` contains the search results.
- `WebSearchResultBlock` is an individual result with a title and URL.
- Citation blocks carry the text that supports Claude's statements.

Together they reveal what Claude searched for and which sources it found, and each type is designed for its own kind of UI rendering. Your organization must enable the Web Search tool at https://platform.claude.com/settings/capabilities before you can use it.